# Owner procedure: allowing domains for personal Claude Code cloud environments with the unified HIPAA configuration

This procedure is for an Owner whose organization has the unified HIPAA configuration applied. It covers Claude Code cloud sessions in **Default** and in members' other personal environments. Shared environments don't get the domains allowed here.

## Turn on network egress

Go to **Organization settings > Capabilities**, turn on the **Allow network egress** toggle, and accept the notice if one appears. The setting reaches beyond Claude Code: code execution in chat and Cowork can also reach the domains allowed under it. Any values saved earlier take effect again the moment the toggle is on, so review the rows below it right away and change what you no longer want.

## Set Domain allowlist

| Value | Result for cloud sessions |
| :- | :- |
| **Package managers only** | The npm, Yarn, PyPI, and crates.io registries and a few other hosts, such as Ubuntu's package archives and `raw.githubusercontent.com`, but not the whole default allowlist |
| **None** | Only the hosts under **Additional allowed domains** |
| **All domains** | No domain that you allow here is reachable |

Because **All domains** leaves cloud sessions unable to reach the domains allowed in these rows, select one of the other two values. Accept the notice if one appears after a change.

## Fill in Additional allowed domains

Add every other host by its exact name, such as `registry.example.com`. Cloud sessions skip wildcard entries such as `*.example.com`, and they skip internal names such as those ending in `.internal` or `.local`.

The developer finishes the job by selecting **Limited** in their environment, saving, and starting a new session.